**Design note: a long-document pipeline on Claude Opus 5**

**Purpose.** The pipeline loads collections of technical manuals into Claude Opus 5 (`claude-opus-5`) and produces long rewrites.

**Input sizing.** Claude Opus 5 has a 1M-token context window. A tokenizer converts text into tokens, and on the current one, introduced with Claude Opus 4.7, 1M tokens is roughly 555k words or 2.5M Unicode characters. Models before Claude Opus 4.7 fit about 750k words in 1M tokens. Our estimator uses the 555k figure, so a 700,000-word collection is split even though the older ratio suggests that it would fit.

**Output route.** Rewrites longer than the 128K synchronous Messages API limit go through the Message Batches API with the `output-300k-2026-03-24` beta header, which allows up to 300k output tokens. Any substitute model for these jobs is chosen from those that support the header. Besides Claude Opus 5, they are Claude Opus 5.5, Claude Opus 4.8, Claude Opus 4.7, Claude Opus 4.6, Claude Sonnet 5.5, Claude Sonnet 5, Claude Sonnet 4.6 and Claude Haiku 5.5. A substitute older than Claude Opus 4.7, such as Claude Opus 4.6, calls for the older words-per-token estimate.

**Limits at run time.** The pipeline queries the Models API at startup, since it gives programmatic access to the limits and capabilities of Claude Opus 5.

**Recent material.** Both the training data cutoff and the reliable knowledge cutoff of Claude Opus 5 are May 2026. The second term means the date through which the model's knowledge is most extensive and reliable. Product changes after May 2026 are supplied in the prompt and counted against the context window.